**Questions and answers: form and URL requests in Claude Code Elicitation hooks**

*When does the hook run?*
The `Elicitation` event fires when an MCP (Model Context Protocol) server requests user input mid-task. Without a hook, Claude Code opens an interactive dialog. A hook can answer in code and skip that dialog entirely. Its matcher is tested against the name of the MCP server.

*What does the hook receive?*
It gets the common input fields plus `mcp_server_name` and `message`. Four more fields are optional: `mode`, `url`, `elicitation_id` and `requested_schema`.

*How do I tell the kinds of request apart?*
Look at `mode`. A form request, which is the usual case, has `"mode": "form"` and a `requested_schema` describing the fields to fill in:

```json
{"type": "object", "properties": {"username": {"type": "string", "title": "Username"}}}
```

A URL request serves browser-based authentication. It has `"mode": "url"` and an address in `url` (common fields omitted):

```json
{
  "hook_event_name": "Elicitation",
  "mcp_server_name": "my-mcp-server",
  "message": "Please authenticate",
  "mode": "url",
  "url": "https://auth.example.com/login"
}
```

*Can my hook accept a URL request to save the user a click?*
Returning `accept` for a URL-mode request skips the dialog, so the URL never opens. To let the user sign in through the browser, print nothing and exit 0, which hands the request to the dialog.

*What if the hook should refuse URL requests?*
Exit 0 and print a decline. The server receives `decline`, and no dialog appears:

```json
{
  "hookSpecificOutput": {
    "hookEventName": "Elicitation",
    "action": "decline"
  }
}
```

*Should one script handle both modes?*
It can, provided it branches on `mode` first. The sample URL request above has no `requested_schema`, so form-filling code must not assume that field exists.